A computer science lecturer was teaching during the livestream of Anthropic's San Francisco conference. He now wants real examples of companies putting agents into production to show his students.

Recordings of the Code w/ Claude SF 2026 keynotes and breakout sessions were posted on YouTube, according to Anthropic's recap of May 12, 2026. The talks cover two kinds of material. Some go behind the scenes of building Claude with Anthropic teams. Others share how customers such as Asana, Cursor, GitHub, Replit, and Vercel are designing production-ready agents and, in Anthropic's words, "pushing the boundaries of agentic development." The customer talks match the lecturer's purpose most directly. Anthropic also told readers to stay tuned for technical tutorials, guides, and customer stories inspired by the talks.